The tighter of two deadlines decides when a user is warned that a community legal skill may be stale. One deadline comes from the skill itself, as `last_verified` + `freshness_window`. The other is the user's own maximum-age threshold for bundled reference material. When the tighter one is past, a warning is surfaced by the skill-installer before the skill runs. That is the freshness policy which the cold-start interview of the Legal Builder Hub plugin, in anthropics/claude-for-legal, writes into the practice profile.